A game developer's cleanup script stripped the `.git` file out of several folders, including one under `.claude/worktrees/` that Claude had created for a Claude Code background session. She deleted the session afterward, found the folder still sitting in her repository, and worried that the commits were gone.

This is expected behavior. If a worktree directory that Claude created inside the repository has lost its `.git` file, deleting the session doesn't remove the directory. It stays on disk, and she has to remove it herself. The outcome is the same whether she pressed `Ctrl+X` twice in agent view (the research-preview screen opened with `claude agents`) or ran `claude rm <id>`.

Her commits survive as well. The branch that belonged to the worktree is still in the repository, so everything committed to that branch remains available.